**`verify_prompt_for`: the second wave's instructions**

`verify_prompt_for(subtask, result)` builds the prompt for the second wave in Anthropic's Python orchestration mode example for the Claude API. That wave starts after the first set of parallel subagents completes, and it reuses the same subagent path to try to refute each result. The prompt opens:

```python
"Adversarially verify the subagent result below: try to REFUTE it. Re-derive the "
"claims yourself with bash rather than trusting the result, and look for evidence "
"that contradicts them. Default to refuted if uncertain. Call report_findings with "
```

The verifier's summary then starts with `refuted:` or `confirmed:`.